A student building a command-line study helper logs every message that comes back from Claude and gets whole objects on the screen when she wanted sentences.

In the TypeScript Agent SDK, human-readable output comes from the assistant messages. The code filters for `msg.type === "assistant"`, keeps the content blocks whose type is `"text"`, and joins their text:

```typescript
import { query } from "@anthropic-ai/claude-agent-sdk";

const q = query({
  prompt: "Hello!",
  options: { model: "claude-opus-4-7" }
});

for await (const msg of q) {
  if (msg.type === "assistant") {
    const text = msg.message.content
      .filter((block) => block.type === "text")
      .map((block) => block.text)
      .join("");
    console.log(text);
  }
}
```

The same loop body works for messages from `session.stream()` in the V2 session API. That API was last included in Agent SDK 0.2.x and was removed in 0.3.142, so `query()` is the supported choice for her helper.